**Note to a new teammate: check `caller` before assuming a server tool is waiting**

You will soon see a Claude API response with `stop_reason: "tool_use"` that holds a `server_tool_use` block without a result. Server tools are the ones Anthropic runs, and client tools are the ones our code runs and answers with a `tool_result`. The API sets no special marker for an unfinished server call. We find one by looking for a `server_tool_use` block, or an `mcp_tool_use` block from the MCP connector, whose `id` has no matching result block in that response. Calls that already have their result are complete.

When Claude called both tools directly, that shape means the server tool is deferred until we return our client results. With programmatic tool calling it means something else. There, code running in the `code_execution` tool made the client call, and the `tool_use` block has a `caller` field that names the `code_execution` block responsible. That code has already started and is paused, waiting on us. Our results resume it and do not start a deferred tool.

The user message we send is the same in both cases: only `tool_result` blocks, one for each client `tool_use` block in the response.

```json
{
  "role": "user",
  "content": [
    {
      "type": "tool_result",
      "tool_use_id": "toolu_01PjgRJLbXrXEMZwDNYLnBqk",
      "content": "Linux demo-host 6.8.0-52-generic x86_64 GNU/Linux"
    }
  ]
}
```

Two extra points apply to the programmatic case. First, the request also passes back the `id` from the response's `container` field. Second, do not expect the `code_execution` result block in the very next response. It arrives once the code completes, and that can take more than one round of tool results.